**Q: I just signed up for Claude Free and I'd actually be happy for my conversations to help make Claude better. Is there a switch for that somewhere?**

There is. On Claude Free, Pro or Max, look for Model Improvement in your Privacy Settings. Enabling it is how you choose to let Anthropic use your chats and coding sessions to improve Claude, and coding sessions include Claude Code used from an account on one of those plans. One exception matters if you want to contribute: Incognito chats are left out. Anthropic does not use them to improve Claude even while Model Improvement is turned on, so only your non-Incognito conversations are covered by that choice.